Keeping a standing persona while changing one rule later does not force a choice between two mechanisms in the Claude Messages API. The persona stays in the request's top-level `system` field, whose instructions span the whole conversation. The later rule is written into `messages` with `role: "system"` and governs what comes after that point. Should the later rule contradict the standing text, it wins for the turns that follow it. This second mechanism, available on supported models including Claude Opus 5.6, is the mid-conversation system message.